**Q: I was told the `post-session` hook always finishes before a released session can resume elsewhere. Yet one resumed on another Claude Code self-hosted runner while my hook was running. How?**

"Always" overstates it. On a runner at v2.1.236 or later, a session that is waiting for the user to answer a prompt, such as a permission prompt, is released first, and the `post-session` cleanup hook runs afterward. A user message sent during the hook can therefore resume the session on another runner before the hook finishes. The hook-first order covers sessions that are idle after a turn or that timed out at startup.

Check your version as well: before v2.1.236, the runner released first and then ran the hook in both cases. Self-hosted environments are a public beta on Team and Enterprise plans.